`append_only_history` is a setting in the agent config of anthropics/commerce-agents, the repository of a Claude shopping agent and merchant agent. It is true for models after Claude 5.0, and its value picks which turn loop the runtime uses. The repository's deployment guide names three behaviors of those models: they sign their thinking over the conversation that came before it, they refuse a forced `tool_choice`, and they return any text written beside a tool call as a hidden thinking block.